**Q: How does the board-minutes skill in Anthropic's corporate-legal plugin work out who attended? I'd rather not retype the whole board roster.**

You shouldn't need to retype it. In Step 2, attendance, the board-minutes skill asks for the attendee list or offers to pull it from the calendar invite if the calendar connector is authorized. For directors, it starts from the board composition stored in `~/.claude/plugins/config/claude-for-legal/corporate-legal/CLAUDE.md`. That roster is only a starting point, so Claude then asks which directors were actually present, which were absent, and whether any absent directors had advance notice. It also asks who chaired the meeting and who acted as secretary.